**Q: A Claude Security scan just came back with a pile of findings. Some are noise, some are one-line fixes, and some are design problems. How should I sort them?**

Anthropic's AI-native SDLC playbook advises triaging with each finding's confidence rating in hand. When dismissing one, give a reason, so the dismissal is recorded and the same finding does not return as new on the next run.

For a bounded finding, open the suggested patch in Claude Code on the Web, review it, and send it through the PR review gate like any other change. The agent that proposed the fix has no route to approve it.

Anything wider than one patch, such as an architectural weakness or a pattern repeated across services, is written up as `intent.md`, the playbook's planning document, and started at Stage 1: Plan.